Ski instructors at a mountain resort keep email addresses from the ski school's own domain. The resort's developer asks them to fill in a form whenever they log out or add a device, because those events never reach the staff dashboard.

The Activity Feed of Claude's Compliance API records these account-level activities once the resort's parent organization verifies that domain. The procedure is the **Verify your domain(s)** step in the [Set up single sign-on (SSO)](https://support.claude.com/en/articles/13132885-set-up-single-sign-on-sso) guide.

One consequence needs checking first. If the parent organization requires SSO, the newly verified domain requires it as well, for the same products. That reaches everyone with an address on the domain, including ski school employees who are not members of the resort's organization. Anyone not set up in the identity provider is then unable to sign in, so those people should be added beforehand.